A team with a mix of Mac, Linux and WSL (Windows Subsystem for Linux) machines can share one install line for Anthropic's Claude Platform command-line tool:

```bash
curl -fsSL https://platform.claude.com/install/ant.sh | sh
```

Teammates on macOS have Homebrew as a second choice, through `brew install anthropics/tap/ant`. Either way, the tool that ends up installed is the `ant` CLI, which handles signing in for local development with Claude Managed Agents (beta).